The server timeout is the length of time the Claude API works on a single request, and its default is 60 minutes. An application shortens it by sending the Resumable Messages beta header, `resumption-2026-10-08`, and adding the top-level field `server_timeout_minutes` to the request body. The field takes an integer from 15 to 60. This line, at the top level of the body, sets the lowest value:

```json
"server_timeout_minutes": 15
```